**Our coding agent uses Claude Sonnet 5.5. When someone adds a comment while tools are still running, do I relay it as a system message like on other models?**

Not on that model. The general Messages API pattern, on supported models such as `claude-opus-5-6`, is to pass the follow-up as a `role: "system"` message after the next tool result. The model then folds the input into the work in progress and doesn't treat it as a fresh request to switch to. Claude Sonnet 5.5 and Claude Haiku 5.5 are the exceptions. For those two, keep the follow-up in the `user` message that carries the tool results, and append the person's words as a `text` block after the last `tool_result` in that same message.